If 30 people in an organization occupy a seat tier in Claude for government, lowering that organization's allocation for the tier to 25 fails until enough of them are off it. The tenant administrator asks the organization's owners to unassign people, then tries the reduction again. The refusal appears as a rejected save on the Seats page in the tenant admin portal.